**"Signed in to Cloud gateway as" and "Connected to Cloud gateway"**

**Signed in to Cloud gateway as**, followed by the user's email address, is a prompt the Claude Code terminal may show after browser sign-in to Claude for Government, where Claude Code is in early access. If it appears, the user confirms with **Yes, continue**. The terminal then shows **Connected to Cloud gateway**, and Claude Code downloads the organization's settings and restarts to apply them.